The Zoom plugin's known-limitations reference, part of a partner-built Claude plugin in Anthropic's knowledge-work-plugins repository, warns about error code 0 in Zoom SDKs. The enum value 0 often represents success, not failure. Developers are told to always check the SDK enum values and not to assume in their error handling that 0 means an error. Its example is taken from the Meeting SDK:

```cpp
// Example: Meeting SDK
SDKERR_SUCCESS = 0  // This is success!
SDKERR_UNKNOWN = 1  // This is an error
```